A sailing school's lone developer wants the booking app to turn weather forecasts into short crew briefings, and later to hand longer planning jobs to an agent. She is unsure whether that means two services and how much setup comes first.

One API serves both goals. The Claude API is a RESTful API at `https://api.anthropic.com` that lets a developer's code use Claude models and Claude Managed Agents. Her app can send messages to Claude for the briefings, and it can run agent sessions in managed cloud sandboxes for the bigger jobs (the Sessions API is in beta).

There are two prerequisites: a Claude Console account, at `https://platform.claude.com/`, and a way to authenticate. Before touching the booking app's code, she can try a sample forecast in her browser with the Console's playground at `platform.claude.com/playground`.